"Core meeting controls" is a group of six modules in the Electron Meeting SDK module map that ships with the partner-built Zoom plugin for Claude, in the GitHub repository anthropics/knowledge-work-plugins. Its members are `zoom_meeting_audio`, `zoom_meeting_video`, `zoom_meeting_share`, `zoom_meeting_participants_ctrl`, `zoom_meeting_chat` and `zoom_meeting_recording`. The map lists them as these files:

```
module-zoom_meeting_audio.md
module-zoom_meeting_video.md
module-zoom_meeting_share.md
module-zoom_meeting_participants_ctrl.md
module-zoom_meeting_chat.md
module-zoom_meeting_recording.md
```